`validateDecision` checks the chosen primary skill against the detected signals in the example `zoom-general` router of the partner-built Zoom plugin (anthropics/knowledge-work-plugins) and returns an array of warning strings. It warns when meeting embed, custom meeting UI or custom video intent does not match the primary skill. Two further warnings cover mixed intent: custom meeting UI together with custom video, and REST together with a meeting embed or custom video.

```ts
if (s.meetingCustomUi && s.customVideo) {
  warnings.push('meeting UI intent and custom video intent both detected; prefer Meeting SDK Component View unless the user explicitly wants a non-meeting session');
}
if (s.restApi && (s.meetingEmbed || s.customVideo)) {
  warnings.push('mixed SDK + REST intent; keep SDK as primary and use REST only for resource workflows');
}
```